Higher token usage is the trade-off for learning about a codebase while getting work done with Claude through one particular marketplace plugin. When enabled, that plugin has Claude add 2-3 key educational points about the user's code as it writes, and the extra instructional text is what consumes the additional tokens. The plugin in question is Explanatory Output Style, listed in the Claude marketplace.